**Typed a new timeout on the Inference hooks page and it didn't stick, though my Mode change did. What needs an explicit save?**

It depends on the control. On the Inference hooks settings page in Claude Enterprise, where you decide what your AI security server inspects, saving works like this:

- The check switches, such as **Check files**, ask you to confirm and then save by themselves.
- **Mode** and **Files over the limit** save the moment you pick an option.
- **Prompt verdict timeout (ms)** needs a click on **Save changes**.
- **File verdict timeout (ms)** and **Largest file size (MB)** save with **Save changes** or the Enter key, and **Discard** drops the edit.

Your **Mode** selection saved instantly, while the timeout was waiting for **Save changes**. The file settings belong to file checks, which are in beta.